A QA lead at an online retailer needs more than help writing functions. She wants checks that a shopper can move through a whole flow in the interface, and her colleagues want help with migrations and documentation.

Zencoder's agent suite spans these jobs, and Anthropic's case study reports that Zencoder integrated the Claude Code SDK across all of it. The suite includes three groups:

- coding and unit testing agents
- specialized agents for tasks like migrations, documentation and team-specific workflows
- Zentester, an end-to-end testing agent that uses UI test automation to validate entire user flows

Zentester is the piece that matches the QA lead's need, since it validates complete user flows through the interface. The specialized agents cover the migration and documentation work her colleagues raised.